**The `caller` field of a `tool_use` block**

The `caller` field on a Claude API `tool_use` block records how the tool was invoked when programmatic tool calling (PTC) is in use. PTC, enabled through the beta messages API with `advanced-tool-use-2025-11-20`, lets Claude write code that calls tools from the code execution environment. In the Claude Cookbook's Python tutorial of November 24, 2025, `block.caller["type"]` holds `"code_execution_20250825"` for a call made from that environment and `"direct"` for a call that the model made itself.

```python
caller_type = block.caller["type"]
if caller_type == "code_execution_20250825":
    print(f"[PTC] Tool called from code execution environment: {tool_name}")
elif caller_type == "direct":
    print(f"[Direct] Tool called by model: {tool_name}")
```